The `intent.md` play in Anthropic's AI-native SDLC playbook has one leading indicator: the time from first conversation to a committed `intent.md` proto-spec, read from git history. The playbook expects it to fall from a multi-week elicitation and refinement cycle to hours. It names two lagging indicators. The survival rate is the share of `intent.md` files the product owner accepts into Stage 2: Design rather than closes. The other counts changes to an `intent.md` after the first commit of `spec.md`, the requirements and design spec, for the same change.